An interface that wants to show users what Claude Opus 5.6 is doing while it thinks can display short, streamed labels describing the current work. These labels replace the thinking summary. The feature is called thinking titles, it is in beta on Claude 4 and later models, and the setting that turns it on is:

```text
display: "titles"
```